**Q: After I log in to an MCP server through the browser, do I need to save the token somewhere and renew it myself?**

No. Once you complete an OAuth sign-in to an MCP (Model Context Protocol) server, Claude Code stores the authentication tokens securely and refreshes them automatically.

You may still have to sign in again at some point. When a server rejects your stored token with `401 Unauthorized` and the stored login has a refresh token, Claude Code refreshes the token and retries the request. If the server rejects that attempt too, `/mcp` shows that the server needs authentication, and you sign in from the server's menu there.